**Keeping an existing collector fed after gateway sign-in**

Suppose developers send Claude Code metrics and logs to a company collector today, and the organization is rolling out the Claude apps gateway. Once they sign in, their exports go to the gateway, which accepts and throws away any signal it has nowhere to forward. To keep the collector receiving data, register it as a destination and switch on the extra signals the developers use. The key for this is `telemetry.forward_to` in `gateway.yaml`:

```yaml
telemetry:
  forward_to:
    - url: https://otel-collector.internal.example.com
      metrics: true
      logs: true
```

Logs can carry full Bash commands and file paths, so confirm the collector's access controls and retention policy first.